Amara has a call with a portfolio company's leadership tomorrow. She wants a short document that tells her where the business stands and what to ask.

The summary defined by the portfolio-monitoring skill, in Anthropic's anthropics/financial-services repository, has five parts:

1. A one-paragraph executive summary in the form "Company X is tracking [ahead/behind/on] plan..."
2. A table of key performance indicators (KPIs) showing actual vs. budget vs. prior period.
3. Red and yellow flags with context. Yellow means 5-15% below plan, and Red means more than 15% below plan or a covenant breach risk.
4. Covenant compliance status, if applicable.
5. Questions for management.

The skill calls for this summary to be concise. Amara can read the first part for the overall position and take the fifth part into her call.